The web fetch tool on the Claude API consumes tokens according to the content it retrieves. Typical figures are approximate:

| Content | Size | Tokens |
| --- | --- | --- |
| Average webpage | 10 kB | about 2,500 |
| Large documentation page | 100 kB | about 25,000 |
| Research paper PDF | 500 kB | about 125,000 |

These examples help in estimating cost, since fetched content that enters the conversation context is charged at standard token costs.